**`agent_toolset_20260401`: what its web tool entries accept**

`agent_toolset_20260401` is the agent toolset type in Claude Managed Agents (beta header `managed-agents-2026-04-01`). Its `web_search` and `web_fetch` config entries accept `enabled` and `permission_policy`, plus four further settings with different scopes:

| Setting | `web_search` | `web_fetch` |
| --- | --- | --- |
| `allowed_domains` | yes | yes |
| `blocked_domains` | yes | yes |
| `user_location` | yes | no |
| `max_content_tokens` | no | yes |

An entry may hold either domain list but not both. `user_location` localizes search results, and `max_content_tokens` caps the fetched page content included in the context.